**The effort parameter first, a reasoning prompt second**

The effort parameter is the first lever when Claude Sonnet 5 reasons shallowly on complex problems: raise it to `high` or `xhigh` rather than prompting around the issue. Prompting is the secondary tool. It applies when finer control is needed on hard workloads at `medium`, or when latency requires staying at `low`. An example of targeted guidance:

```text
This task involves multistep reasoning. Think carefully through the problem before responding.
```